**Total beginner here. I installed the Anthropic PHP SDK, and now I just want to send Claude one message. What does that look like?**

Create a `Client`, then call `create` on its `messages` property. Pass three named arguments: `maxTokens`, the `messages` array and the `model`. Each message is an array with a `role` and its `content`. This request sends a greeting to Claude Opus 5.6 through the Claude API:

```php
use Anthropic\Messages\Model;

$client = new Client();

$message = $client->messages->create(
    maxTokens: 1024,
    messages: [['role' => 'user', 'content' => 'Hello, Claude']],
    model: Model::CLAUDE_OPUS_5_6,
);
```

`Model` is the SDK's `Anthropic\Messages\Model`, and `Model::CLAUDE_OPUS_5_6` selects the model. The reply comes back in `$message`.